Aleksander, a developer reviewing a Claude plugin for his team, asks a practical question: at which moments does it run something, apart from when someone calls on one of its skills?

For the XMemo plugin, which gives Claude a user-owned memory shared with other AI tools, the answer is in its hooks, each named for an event. The Claude marketplace listing shows seven. SessionStart runs when a session starts, and SessionEnd runs when a session ends. PreCompact runs before a conversation is compacted. Stop runs when Claude finishes responding. The other three are PostToolBatch, StopFailure, and TaskCompleted, which appear by name without a description. Aleksander can put all seven names in his review and note the stated timing for the four that have one. The hooks come with the plugin alongside its six skills and the Xmemo connector.